Marta is a wedding photographer with a job in another city next month. She already plans her shoots in Claude and would like to look for a place to sleep without switching to a separate travel site.

The Booking.com plugin, listed in the Claude marketplace on claude.com, covers this. Its listing is headed "Find hotels, homes and more" and says that users can search, compare and find their next stay directly in Claude. Marta could therefore look at both hotels and homes within the same conversation.

To get it, she opens the Booking.com page at claude.com/marketplace/plugins/booking and selects the "Add to Claude" button, which opens in a new tab. The page carries a warning to use only plugins from developers one trusts, so she should decide whether she trusts the developer before adding it.